**I'm writing a runbook for our on-call rotation and need pass criteria for the Claude Enterprise MCP tunnel we deployed with Helm. What does "healthy" look like in the pod list and the logs?**

Put three conditions in the runbook. First, each gateway pod (label `app.kubernetes.io/component=gateway`) shows `2/2` under `READY`. Second, the log of the `tunnel-client` container has `relay authenticated` lines, and those lines list your route names. Third, the same log has no `at capacity` line.

The `relay authenticated` message is the sign that Anthropic accepted the connect token, the credential that the install keeps in the `tunnel-connect` Secret. If any of the three conditions fails, treat the connection check as failed and troubleshoot. These criteria cover the connection only. Whether the tunnel domain and the certificate are correct is proven by a tool call through a connector.